Buttons, forms and slash commands wait until a Zoom Team Chat integration has been validated with one plain text message. For an integration that posts as a user through the Team Chat API, that message is a channel message. For one that posts as a bot through the Chatbot API, it is a bot message. The Zoom plugin for Claude, in Anthropic's knowledge-work-plugins repository, recommends this order in its Team Chat get-started guide and calls the check a minimal smoke test.